**When `deploy-checklist` is meant to be used**

The `deploy-checklist` skill in Anthropic's Engineering plugin (knowledge-work-plugins repository) describes itself as a "Pre-deployment verification checklist" and names four situations for its use. The first is being about to ship a release. The second is deploying a change that involves database migrations or feature flags. The third is verifying CI (continuous integration) status and approvals before going to production. The fourth is documenting rollback triggers, the conditions for undoing a deploy, ahead of time.